**Refactoring walkthrough: from a typed call to a raw call in the Anthropic C# SDK**

A method in a .NET application returns Claude's reply, and its caller now also wants the HTTP status code.

**Before.** The code has the standard shape of the Anthropic C# SDK: a `Params` instance goes in and a C# class comes out. Here `MessageCreateParams` yields `Task<Message>`.

```csharp
MessageCreateParams parameters = new()
{
    MaxTokens = 1024,
    Messages = [new UserMessageParam { Content = "Name three sorting algorithms." }],
    Model = Model.ClaudeOpus5_6,
};

var message = await client.Messages.Create(parameters);
```

These types are designed around the documented Claude API, although the SDK also supports working with undocumented or not yet supported parts of it.

**After.** Prefixing the call with `WithRawResponse` exposes the headers, the status code and the raw body. The prefix works for any HTTP method call on a client or a service. The typed result is then recovered with `Deserialize()`:

```csharp
var response = await client.WithRawResponse.Messages.Create(parameters);
var statusCode = response.StatusCode;
var headers = response.Headers;
Message message = await response.Deserialize();
```

**If the call streams.** `Deserialize()` is the method for non-streaming responses. A raw streaming response is parsed with `Enumerate()`, which produces an `IAsyncEnumerable`:

```csharp
var response = await client.WithRawResponse.Messages.CreateStreaming(parameters);
await foreach (var item in response.Enumerate())
{
    Console.WriteLine(item);
}
```

In both cases parsing is optional, so code that needs only the headers can skip it.